**Is there one ZDR deadline, or several?**

*I'm building the rollout timeline for offering zero data retention (ZDR) on Claude to our customers.*

Track three checkpoints. The default is that all setup is complete before you offer an end customer ZDR on the covered models. If Anthropic gave you a later date for a specific model, finish setup for that model by that date instead, but you might need to accept the terms before then. The last checkpoint is communication. Hold off on telling an end customer that ZDR applies until access is on and you've recorded that they're eligible, marked them, and moved their traffic.